**Where the full Claude feature set is available**

An application that wants PDF processing, citations, thinking and prompt caching, the full Claude API feature set, should call the native Claude API. That is the interface Anthropic prioritizes for reliability and effectiveness, and it offers the best experience. The alternative route, calling Claude through an official OpenAI SDK by way of the OpenAI SDK compatibility layer, is a stable feature that is meant to keep working without breaking changes. It ranks behind the native interface in Anthropic's priorities.